# Test Plan: Replay Fidelity for a Python Claude Agent

**Scope.** These tests cover the `replay()` function that turns stored history into `messages` for a Claude API model with preserved thinking, where each `thinking` block's `signature` ties it to the earlier conversation and to the previous thinking block.

```python
def test_prefix_is_stable(first_request, second_request):
    sent = first_request["messages"]
    assert second_request["messages"][:len(sent)] == sent
```

**T1. Awkward blocks survive.** Feed in an unknown block type and an empty `thinking` block. Both must come back. Dropping or skipping them, filtering on `type == "thinking"`, or losing `signature_delta` in a custom stream parser leads to `predecessor_missing` / `predecessor_reordered`. Also assert that the empty `thinking` field is still present, since omitting only the field returns a 400.

**T2. Partial replay is contiguous.** Where thinking is trimmed, the kept blocks must be an unbroken, ordered window. Removal from the front or back is allowed; removal from the middle is not.

**T3. Tool arguments are untouched.** Execute a call whose input needs normalizing, then check that the replayed `tool_use.input` equals what Claude sent. Normalization happens on a copy; otherwise the break is `tool_use_rewritten` (`blocks_modified`).

**T4. Reminders accumulate.** Run three turns with a per-turn reminder and assert that all copies remain. Injecting one into a user turn and removing it next time, or inserting one retroactively, yields `reminder_stripped`, `history_block_stripped` or `block_inserted`. Two forms are accepted: a turn-scoped system message with `clear_at: "next_user_message"` (beta) appended after the tool results, or, without the beta, a text block after the `tool_result` blocks. For Claude Sonnet 5.5, assert that neither form follows every tool result.